A platform team sends traces from its developers' Claude Code sessions to an observability system. One engineer asks whether turning tracing on means giving up the mode in which code makes tool calls, and whether those calls would show up in the traces.

Claude Code 2.1.333 changed Code Mode to be available in sessions that have OpenTelemetry tracing on, so the team can keep tracing enabled and still use it. The release also settled how the traces look. Each tool call that Code Mode's code makes now gets its own spans, the units of work that a trace records. When the engineer opens a trace from such a session on 2.1.333, she can find those tool calls recorded individually.